Every clinic site labels its booking control differently: "Schedule", "Reserve", or just a calendar icon. The maker of a pet-care appointment app has been hand-writing selectors for each veterinary practice and can't keep up.

Claude's browser use tool (`browser_toolset_20260801`) includes a `find` member for locating elements by description. It takes a natural-language `query`, like `"search field"` or `"add to cart button"`, and an optional `tab_id`. Here the input could be:

```json
{ "query": "book appointment button" }
```

The result lists up to 20 matching elements in the same format that `read_page` uses, each tagged with a reference such as `[ref_2]`. Claude can then aim `left_click` at a referenced element. Because this is a client toolset, nothing runs on Anthropic's side: your application implements the matching against its own browser and applies the 20-match limit itself.